Knitters keep long design chats going in a pattern-drafting app, most of them begun on Claude Opus 5 or Claude Fable 5. The developer is forecasting usage for a move to Claude Fable 5.1 and has left the old reasoning out of the token count, assuming that a new model ignores it.

Claude Fable 5.1 reads `thinking` blocks, the saved reasoning in the history, from Claude Opus 5, Claude Fable 5 and certain other earlier models. For this upgrade the client has nothing to do beyond setting the request's `model` field to `claude-fable-5-1` and sending the same `messages`. The Claude API keeps the blocks and feeds them to the model, and `input_transformations` comes back as `[]`.

Since the model receives those blocks, they are counted in input tokens. The forecast should include every older thinking block still in each chat's history.